List cost is the total that a Claude Managed Agents session budget is measured against. It has three parts: model tokens at the list price of each model served, web searches at $10 per 1,000, and session running time at $0.08/hour. It is different from a contracted price. An organization with negotiated discounts still sees the session hit its cap when the list-price total gets there, and its billed spend may be lower.